A network administrator opening outbound HTTPS for Claude Desktop on 3P should match the Microsoft hosts to the tenant's cloud. The built-in local Microsoft 365 connector calls Microsoft directly from the device, so no Anthropic host has to be allowed for Microsoft 365 data. With the default `azureCloud` value, `global`, devices reach `login.microsoftonline.com` and `graph.microsoft.com`. For GCC High (`us-gov-high`), allow `login.microsoftonline.us` and `graph.microsoft.us` instead. For DoD (`us-gov-dod`), sign-in still goes to `login.microsoftonline.us`, while the Graph host becomes `dod-graph.microsoft.us`.